The analyst consensus block sits below the estimates table on the S&P Global tear-sheet skill's Equity Research Tear Sheet when the tools return the data:

```
| Analyst Consensus | |
|---|---|
| Mean Price Target | $XXX |
| # of Estimates | XX |
| Buy / Hold / Sell | XX / XX / XX |
```

If price target or recommendation data is unavailable, the block is omitted rather than shown with empty rows. Claude is told never to fabricate or estimate consensus figures. Thinly covered companies may show only revenue and EPS estimates, and with no consensus data at all, Consensus Estimates is skipped with the note "Consensus estimates not available."